A staff directory widget at a landscaping company lists everyone in Claude Enterprise along with their role. The next feature is a "who is on this crew" view, and the developer finds that the current key cannot see who belongs to each team.

Admin API user management divides its permissions into two pairs on an Enterprise Admin API key. Members, invites and roles sit under `read:members` and `write:members`. Groups sit under `read:rbac_groups` and `write:rbac_groups`.

The widget's key holds `read:members`, which lists and looks up members and invites and also reads roles and their permissions. The membership of a group is on the other side of the split: it takes `read:rbac_groups`, which reads groups and their members. A display-only widget needs just those two read scopes, and the primary owner is the one who can select them.